**Q: In my Zoom Meeting SDK web app I join the meeting first and hook up event handlers afterwards. That's the expected order, isn't it?**

No, the handlers come at the very start. The Zoom plugin in Anthropic's knowledge-work-plugins repository sets out this lifecycle in its Meeting SDK Web Client View 5-Minute Preflight Runbook:

1. Initialize the SDK and register event handlers.
2. Authenticate the SDK session/token.
3. Join or start the meeting or webinar with credentials appropriate to the role.
4. Handle in-meeting events and updates to network and media state.

Registration belongs alongside initialization in step 1, two steps ahead of the join or start call, and authentication has to fall between them.